**Limiting how much a plugin eval can spend**

Each run of a Claude Code plugin eval calls a model on your account, and `claude plugin eval` applies no cost limit unless you set one. The limit you can set is approximate: it is compared with a list-price estimate, not plan usage, and only at the moment before a new run begins. Runs already under way complete and may push the total over. Exit code 2 and partial results signal that some run never started. The option is `--max-cost-usd <usd>`, for example `--max-cost-usd 20`, in Claude Code v2.1.269 or later.